`Encrypt` and `Decrypt` are the call names that AWS CloudTrail shows on a customer-managed key, your own AWS KMS key, attached to an Enterprise Frontier Safeguards (beta) workspace on Claude Platform on AWS. You see `Encrypt` or `Decrypt` entries once the key takes effect. They do not correspond one to one with traffic, because CloudTrail does not show a call for each request.